The cron time arrives, the platform tries to start an agent session, and creation is rate-limited or the `environment` turns out to be archived. No session exists to inspect, yet the attempt still leaves a trace. Claude Managed Agents (beta) stores a record for each trigger attempt of a scheduled deployment, covering the ones that work as well as the ones that fail. That record is called a deployment run, and developers read it to follow trigger outcomes apart from what happens inside sessions.